Priya, a curriculum director in a US K-12 district, is skeptical of free offers. She assumes a no-cost district rollout of Claude means a stripped-down chat window, and her computer science teachers want coding tools.

A Claude for Teachers school or district organization is broader than she expects. Staff get the full Claude Enterprise product at no cost: Claude on web, desktop, and mobile, plus Claude Code, Cowork, and Claude Design. Each staff member has the same usage allowance as an individual Claude for Teachers account. Claude for Teachers is free for verified US K-12 educators through July 30, 2028.

What teachers actually see depends on the organization's admins, who choose which features, models, and connectors are enabled. If Priya wants her computer science teachers to use Claude Code, she should ask the district's admin to enable it.